**Annotated listing: reading a manual tool-input loop in the Anthropic Python SDK**

An SDK accumulator helper joins streamed tool input for you. Writing the loop yourself makes sense when your SDK has no such helper or when you want complete control over assembly. This listing does it for a tool with fine-grained tool streaming enabled, which means its input arrives without server-side validation.

```python
import json
import anthropic

client = anthropic.Anthropic()
tool_inputs: dict[int, str] = {}  # (A)

with client.messages.stream(
    model="claude-opus-5-6",
    max_tokens=1024,
    tools=[
        {
            "name": "get_weather",
            "description": "Get current weather for a city",
            "eager_input_streaming": True,
            "input_schema": {
                "type": "object",
                "properties": {"city": {"type": "string"}},
                "required": ["city"],
            },
        }
    ],
    messages=[{"role": "user", "content": "Weather in Lisbon?"}],
) as stream:
    for event in stream:
        match event.type:
            case "content_block_start" if event.content_block.type == "tool_use":
                tool_inputs[event.index] = ""  # (B)
            case "content_block_delta" if event.delta.type == "input_json_delta":
                tool_inputs[event.index] += event.delta.partial_json  # (C)
            case "content_block_stop" if event.index in tool_inputs:
                raw_input = tool_inputs[event.index]
                try:  # (D)
                    parsed = json.loads(raw_input)
                except json.JSONDecodeError:
                    print(f"Invalid tool input: {raw_input}")
                else:
                    print(f"Tool input: {parsed}")
```

**(A)** The dictionary maps each `event.index` to its own accumulated string.

**(B)** The guard admits only `tool_use` blocks. The start event contains `input: {}`, but the code ignores it, because that object is a placeholder marking the block's slot in the content array. The mismatch between this object and the strings that follow is intentional.

**(C)** Only deltas of type `input_json_delta` reach this line. Their `partial_json` fragments are what build the real input.

**(D)** The stop case fires only for indexes that step (B) registered. Parsing happens here, once the block has closed, and `json.JSONDecodeError` is caught because unvalidated fragments may not add up to valid JSON.

Steps (B), (C) and (D) are the whole accumulation contract: initialize on start, append on delta, parse on stop.